Claude Platform on AWS is an offering that Anthropic launched on May 11, 2026. It brings the Claude API to infrastructure that Anthropic manages and that customers reach through AWS. Billing runs through AWS, and authentication uses IAM. Its native AWS endpoints cover the full Messages API, the Files API, the Message Batches API, Claude Managed Agents, Agent Skills, code execution, and tool use.